Which tools can Claude reach from a Slack group DM? The answer lies with an admin: whatever connections were set for the Slack workspace and the organization are the ones Claude uses there. This is how Claude Tag, the Claude agent in Slack, gets its access in any group DM that includes it. A participant's personal claude.ai connectors are a separate path, available only for that person's own task and only once that person has allowed their use.